`WebFetch(domain:host)`, `Edit(path)`, and `Read(path)` are the three kinds of permission rules from your settings files that Claude Code can apply to shell commands in its Bash sandbox. `WebFetch(domain:host)` allow and deny rules govern domains. `Edit(path)` allow and deny rules govern write paths. For read paths, the rules that carry over are `Read(path)` deny rules. Picking **Yes, and don't ask again** on a network prompt adds a `WebFetch(domain:host)` allow rule.